# Pull request description: upgrade the ticket router to `@anthropic-ai/sdk` 1.0.0

This PR moves our TypeScript service to version 1.0.0 of Anthropic's SDK, the first release that uses Claude API version `2026-10-21`. A client now holds a single credential, so five spots in the code changed.

**1. Constructor cleanup.** We were passing two credential options. In v0 the API key went out and `credentials` was ignored. In v1, two or more of `apiKey`, `authToken`, `credentials`, `config`, and `profile` throw a `TypeError`, both in `new Anthropic()` and in a single `withOptions()` call. Values of `null` and `undefined` are not counted.

```typescript
// Removed
const client = new Anthropic({ apiKey, credentials });
// Added
const client = new Anthropic({ credentials });
```

**2. Client copies.** `client.withOptions({ authToken })` is now enough to switch a copy to a token. The credential passed replaces the copied client's own, so the neighboring `apiKey: null` is deleted.

**3. Gateway client.** One path authenticates to our gateway with a token and to the Claude API behind it with a key. The token stays in `authToken`, and the key becomes a default header:

```typescript
const viaGateway = new Anthropic({
  authToken,
  defaultHeaders: { "X-Api-Key": apiKey }
});
```

The gateway must strip its `Authorization` header before forwarding, because the Claude API expects one credential per request.

**4. Bedrock key lookup.** `AnthropicBedrock` keeps its key in `client.apiKey`, not in `client.authToken` as v0 did, so our helper reads the new property. On the AWS and Bedrock clients, `apiKey: null` now clears the key and the client signs with AWS credentials.

**5. Profile names.** v0 skipped an `ANTHROPIC_PROFILE` that named a missing profile. In v1 the first request throws an `AnthropicError`. `loadConfig()` with no argument follows the client's lookup order and throws the same error.